encoder.py in toml 0.10.2 contained two dead branches, as recorded in the run1-toml artifacts of Anthropic's code-migration-kit-with-claude-code: a Python 2 guard at line 87 and an unreachable list branch at line 260. Their presence helped the file get chosen for the stress test, since they tested the run's "port-dead-code-1:1" posture, meaning dead code is carried over one-to-one in the migration.